A small freight brokerage wants an assistant that logs into carrier portals, fills in pickup request forms, and checks a map widget for the depot location. The developer's hand-written scripts break whenever a portal moves a button.

The browser use tool on Claude Platform fits this job. It lets Claude navigate, read, and interact with webpages in a browser that the brokerage's own application runs. Claude has two ways of working with a page. One is the page's structure: the accessibility tree, elements, forms, and tabs. The other is visual: screenshots and viewport coordinates. A labelled form field can be handled through structure, while the map can be viewed in a screenshot and clicked by coordinate.

To turn it on, the developer adds this to a Messages API request:

```python
tools=[{"type": "browser_toolset_20260801"}]
```